**Kickoff memo: three things to find out before wiring an archive viewer to Claude in Rust**

To the developer picking up the museum archive viewer: it will call the Claude API through the Anthropic Rust SDK, which is in beta. Please answer these before writing the client module.

**What kind of API key were we issued?** A personal or service account key that is scoped to the organization has to be accompanied by a workspace ID, sent in the `anthropic-workspace-id` request header. The Rust SDK can select the workspace per request. A key is also not the only route, as the authentication options include Workload Identity Federation.

**Will the client be configured in code?** If so, start from `ClientBuilder::from_env()` and chain the key:

```rust
let client = ClientBuilder::from_env()
    .api_key("my-anthropic-api-key")
    .build()?;
```

Should we later route traffic through a gateway, that builder also has `.base_url(...)` for the address and `.credentials(...)` for an async function that fetches access tokens.

**In what form do the archive items reach us?** The SDK builds images and documents from bytes, from a URL, from base64 data or from an uploaded file. Ask the archive team which applies to each collection. A hosted photograph, an encoded thumbnail and an uploaded catalog would look like this:

```rust
let question = MessageParam::user([
    ImageBlockParam::from_url("https://example.com/photo.jpg").into(),
    ImageBlockParam::from_base64("iVBORw0KGgo=", Base64ImageSourceMediaType::Png).into(),
    DocumentBlockParam::from_file_id("file_abc123").into(),
    ContentBlockParam::text("Which catalog entry matches these images?"),
]);
```

Note that `from_base64` takes a media type beside the data, while `from_url` and `from_file_id` each take a single string.